Network engineers at a school district are standing up a fresh cluster that assigns only IPv6 addresses. A developer intends to host the bus-routing tools there so that office staff can ask Claude which route serves a given street.

That placement won't work with a Claude Enterprise MCP tunnel. The proxy in the tunnel stack, which is the component that connects to MCP servers, does so over IPv4 only. An MCP server that has nothing but an IPv6 address is out of its reach.

Before deploying, the developer should make sure the bus-routing MCP server is reachable at an IPv4 address. That address must also sit in a range the proxy allows. The default covers only the RFC 1918 private ranges, although another address range can be allowed.